# Audit checklist: Claude Desktop settings whose effect depends on a condition

Some managed configuration keys in Claude Desktop act differently when unset, or only alongside another setting. Check these four on devices running v5.1231.0 (2026-11-10).

- [ ] **`desktopHome` is set explicitly in Code-only deployments.** The case is `coworkTabEnabled` set to `false`, `chatTabEnabled` not `true`, and Code on. Version 5.1231.0 read an unset key there as `off` at launches after 12:00 PM PT on November 10, 2026, leaving people only Code, and as `standard` from 12:00 PM PT on December 17, 2026. Versions 4.4212.0 through 4.23118.1 already read `standard` at launches after 12:00 PM PT on November 10. An explicit `off` is kept. A configuration server that sends the settings needs the key as well.

- [ ] **`mcpScheduledTaskApprovalLifetimeDays` has the intended value.** Version 5.1231.0 made it also govern, in days, a scheduled Cowork task's approval to delete files in one of its folders. Use `0` to turn that approval off. Left unset, the delete approval runs for 30 days, while the task's other approvals have no limit.

- [ ] **`inferenceModelPricingEnabled` is on if the status line shows cost.** The program configured in `sessionStatusLine` gained the input `cost.total_cost_usd` in v5.1231.0, and receives it only while pricing is enabled.

- [ ] **The contents of an export are understood before `exportEnabled` is set in `claudeAiImport`.** Version 4.23118.0 (2026-11-05) added attached files, projects with their files, memory, scheduled tasks, saved skills, uploaded plugins, some app preferences and local MCP servers to the export. Passwords or API keys within them are exported. Sign-ins and the servers' variable values are left behind.